An admin who finds an overly permissive allow rule in a computer's Claude Code managed settings can't delete it from the Enterprise Admin Console, and in version 2.1.337 and later it stays active for signed-in developers. It can be narrowed instead. Because Claude Code applies denials and prompts ahead of allow rules, wherever each rule was defined, the admin writes a counter-rule in the console's JSON under `permissions.deny` or `permissions.ask`.